`section` is an open-ended field on each control in Security posture results from Claude Platform's Compliance API, and it names the group that the control belongs to. It currently has 10 values:

- `identity_access`
- `data_privacy`
- `capabilities`
- `connectors_integrations`
- `chats_desktop_mdm`
- `cowork_admin_console`
- `cowork_desktop_mdm`
- `claude_code_admin_console`
- `claude_code_managed_settings`
- `healthy_adoption`

More can be added. Code that meets a value outside this list should treat it as a section of its own.